**A brief overload wiped out my running jobs**

*So this was painful. My Python agent had three slow jobs going as async tool calls, the Claude API was overloaded for a moment, and suddenly all three jobs were stopped. How did an API hiccup reach my background work?*

Through your cleanup code, most likely. With async tools on the Messages API, your application runs the work while a call is marked `status: "running"`. The Anthropic SDK retries only 2 times by default, so a short overload can end the loop within seconds. If the loop has a `finally` block that stops unfinished work, that block then runs and takes the jobs down with it.

Raise the client's retries, for example with `max_retries=10` in Python, so that the loop has more attempts to get past the overload.